**The `/mcp_oauth_validate` suffix and McpOauthValidate**

`/mcp_oauth_validate` is the suffix that turns a credential's path into a validation request in the Claude Managed Agents API (beta). The operation is McpOauthValidate, and it validates an MCP OAuth credential stored in a vault, the container where Anthropic manages credentials for the developer. The method is `POST`, and the path includes both the vault ID and the credential ID.

```
POST /v1/vaults/{vault_id}/credentials/{credential_id}/mcp_oauth_validate
```